Resumable Messages, the beta feature that continues a stopped Claude turn with a resumption token, has no role inside an Amazon Bedrock batch inference job. A request in such a job is given no token and is not allowed to send one, on `bedrock-mantle` and `bedrock-runtime` alike. Amazon Bedrock also lacks message threads, and that gap exists regardless of whether a request turns Resumable Messages on.